"Categorize" is the first step of the Claude Code Migration Kit's 00b judge-setup prompt. Claude takes the test census from call #3 of the feasibility report, confirms it against the code, and classifies every existing test. A portable test is expressible as an external call that both implementations answer. An internal-bound test depends on functions, private state or language features that won't exist in the target language. Internal-bound tests stay behind, with a note of the behavior they guarded so it isn't lost. Both counts are reported as a grep/file receipt, not a narrated total.